**Finding the setting and role named in Claude Tag's guest refusal**

After Claude refuses to respond in a Slack channel with guests, someone may search the admin console for "Allow Claude to work in channels with guests", the wording in the refusal, and find a different label. They may also take the request to a Slack admin, though the message asks for an owner of the claude.ai organization. The "Claude Tag settings" link in the refusal opens the right admin page, and on the **Advanced** tab the setting appears as **How should Claude work in channels with guests**.